The nightly job that Tomás maintains asks an agent to review a data pipeline and then sends a follow-up request. Whenever the first step ends badly, the script crashes and the follow-up never starts, even though his loop already inspected the failed result.

This is how the Claude Agent SDK behaves. A single-shot `query()` call first yields the error result message and afterward raises an exception in Python, or throws in TypeScript. Reading the result inside the loop doesn't prevent that. Tomás should wrap the message loop in `try`/`except` (`try`/`catch` in TypeScript), so that the next query still runs, whether it's a plain follow-up or one that continues or resumes the session.

```python
try:
    async for message in query(
        prompt="Review the data pipeline",
        options=ClaudeAgentOptions(allowed_tools=["Read", "Glob", "Grep"]),
    ):
        if isinstance(message, ResultMessage) and message.subtype == "success":
            print(message.result)
except Exception as error:
    print(f"Session ended with an error: {error}")
```